**Q: I've written the Python function that I want Claude to use as a tool on Amazon Bedrock. What comes next? Can Claude work from the function alone?**

A: The next step is to write a JSON schema that describes the function. The schema is a structured description that tells Claude which arguments your function expects and how to use it properly. For a weather tool named `get_weather`, for example, the schema states that a `location` argument is required and explains what that value should look like. The configuration can look intimidating the first time you see it, but the process is straightforward once you understand it. The order to follow is the tool function first, then the JSON schema that describes it.